**`BetaManagedAgentsMcpOAuthCreateParams` (Java SDK, beta)**

`BetaManagedAgentsMcpOAuthCreateParams` describes an OAuth credential for an MCP server when that credential is added to a Claude Managed Agents vault, which is a credential store. Its builder in the Anthropic Java SDK takes `mcpServerUrl`, `accessToken`, `expiresAt` and `refresh`. The built object is handed to `.auth(...)` on `CredentialCreateParams`.

```java
CredentialCreateParams.builder()
    .displayName("Alice's Slack")
    .auth(BetaManagedAgentsMcpOAuthCreateParams.builder()
        .mcpServerUrl("https://mcp.slack.com/mcp")
        .accessToken("xoxp-...")
        .expiresAt(OffsetDateTime.parse("2026-04-15T00:00:00Z"))
        .refresh(refresh) // a BetaManagedAgentsMcpOAuthRefreshParams
        .build())
    .build();
```